A property management company moved its maintenance scheduler from the Messages API to Managed Agents and carried over the code that notices declined requests. Since the move, that code has never fired. It still waits for a `message_delta` event and compares `stop_reason` to a string.

Both APIs report streaming refusals (responses stopped by a safety classifier), but in different places:

| API | Where to look | Refused when |
| --- | --- | --- |
| Messages API | `message_delta`, which also carries `stop_details` | `stop_reason` is `"refusal"` |
| Managed Agents | `session.status_idle` | `stop_reason.type` or `stop_details.type` is `"refusal"` |

The scheduler needs the second row. It has to read both fields, because a refused Managed Agents turn can show `stop_reason.type` `"end_turn"` or a `null` `stop_details`. The status changes with the move as well: Available in the Messages API, Beta in Managed Agents, which is listed only for the Claude API and Claude Platform on AWS.